**Checking keys and buckets for Claude on Google Cloud's Agent Platform**

To find out which encryption keys and storage buckets a Google Cloud project has for Claude on Google Cloud's Agent Platform, and what the status of each region is, a caller can ask the Claude API. The request is a `GET` to `/v1/organizations/providers/google/projects/{project_number}/data_controls`, with the project's number placed in the path. Among the beta Organization endpoints, this one carries the name Get Google-Managed Project Data Controls.